Sofia, a graduate student, owns two Macs and runs Chrome on both. Her list of Claude logins therefore has two entries reading "Chrome on macOS." She wants to remove the one for the older machine without kicking herself out of the window she is typing in.

Claude's Active sessions list settles this with the Current session badge, which marks the session in use right now. Sofia opens Settings > Account on the Mac she wants to keep and scrolls to Active sessions, titled "Where you're logged in" in the updated Settings layout. The entry with the badge is the browser in front of her. The unbadged "Chrome on macOS" entry is the other session, and that is the one to log out.